# Restricting cross-session messaging in Claude Code

Cross-session messaging lets Claude, running in one Claude Code session, send a piece of text to another of your sessions. Claude finds targets with the `ListAgents` tool and sends with the `SendMessage` tool. The feature needs Claude Code v2.1.224 or later on macOS, Linux and WSL 2, or v2.1.234 or later on native Windows. Three controls restrict it, and each acts at a different point.

**Approval before a message leaves the machine.** When `isolatePeerMachines` is `true`, Claude Code asks for your explicit approval before Claude's `SendMessage` reaches a cloud session or a Remote Control session on another machine.

```json
{
  "isolatePeerMachines": true
}
```

The prompt appears even in `bypassPermissions` mode, the mode that skips ordinary permission prompts.

**Refusal at the receiving end.** With `crossSessionInbound` set to `refuse`, Claude Code discards the incoming messages that this setting covers. The location of the value decides how firm it is. In `.claude/settings.local.json`, a `refuse` applies over every other source. In `.claude/settings.json` or your user settings, it can be overridden by the `--settings` flag and other sources.

**Removal of the tools.** Permission deny rules that name `SendMessage` and `ListAgents` take both tools out of the session, so Claude can neither send messages nor list sessions. This control has a side effect: subagents and agent-team teammates are messaged with the same `SendMessage` tool, so denying it ends that messaging too.

The refusal and the deny rules can be used separately or together. Refusal limits what a session receives, and the deny rules limit what Claude sends.